A Claude API harness whose requests are refused after a history edit can ask for the affected thinking blocks to be dropped so the request is not rejected. This is opt-in and beta: the request field needs a beta header, as does the response's list of what was dropped. No charge applies to those blocks, but total session cost can rise because the model may redo the reasoning. Rejection remains the default where enforcement applies, and model coverage and failure behavior vary across releases of the preserved-thinking check.